# Reference card: API key headers by language in the SDKs for API version 2026-10-21

Anthropic's SDKs for Claude API version `2026-10-21` move API keys from `X-Api-Key` to `Authorization: Bearer <key>`. In every language this includes `ANTHROPIC_API_KEY`. For each AWS client listed as moving, `ANTHROPIC_AWS_API_KEY` moves with it. Foundry clients send `x-api-key`, and Bedrock clients were bearer-based already.

- **Python.** `api_key` moves on `Anthropic`, `AsyncAnthropic` and `AnthropicAWS`. `AnthropicFoundry` uses `x-api-key`, and `AnthropicBedrockMantle` was already bearer.
- **TypeScript.** `apiKey` moves, also in `@anthropic-ai/aws-sdk`. `@anthropic-ai/foundry-sdk` stays on `X-Api-Key`, and `@anthropic-ai/bedrock-sdk` was already bearer.
- **C#.** `ApiKey` moves on `AnthropicClient` and `ClientOptions`, and in `AwsClientOptions` for the `Anthropic.Aws` release depending on v13. `AnthropicFoundryApiKeyCredentials` uses `x-api-key`, and `MantleAwsClientOptions` was already bearer.
- **Go.** `option.WithAPIKey` and `APIKey` in `aws.ClientConfig` move. `foundry.ClientConfig` and `ANTHROPIC_FOUNDRY_API_KEY` stay on `X-Api-Key`, and `bedrock.MantleClientConfig` was already bearer.
- **Java.** `apiKey` on the `AnthropicOkHttpClient`, `AnthropicOkHttpClientAsync` and `AnthropicBackend` builders moves, as does the `anthropic.apiKey` system property. `FoundryBackend` uses `x-api-key`. `AwsBackend`, `BedrockBackend` and `BedrockMantleBackend` were all bearer before.
- **PHP.** `apiKey` moves on `Anthropic\Client` and `Anthropic\Aws\Client`. `Anthropic\Foundry\Client` uses `x-api-key`, and `Anthropic\Bedrock\MantleClient` was already bearer.
- **Ruby.** `api_key:` moves on `Anthropic::Client` and `Anthropic::AWSClient`. `Anthropic::FoundryClient` uses `x-api-key`, and `Anthropic::BedrockMantleClient` was already bearer.

The destination header is the one already used by the auth token option: `auth_token` in Python and Ruby, `authToken` in TypeScript, Java and PHP, and `AuthToken` in C#.